A reviewer looking at a pull request that raises the Anthropic Python SDK from 0.x to 1.x needs a complete list of what breaks, so that each edit can be checked and nothing is missed. That list exists, with before and after code shown for every breaking change, and it is the authoritative record for this upgrade. Anthropic keeps it in the Python SDK's GitHub repository under the name `MIGRATION.md`, reachable at `https://github.com/anthropics/anthropic-sdk-python/blob/main/MIGRATION.md`.